**Hard freeze in the MCP release cycle**

Hard freeze is the stage of the Model Context Protocol (MCP) release cycle that begins 1 month before a specification release, as defined in SEP-3398, a process proposal accepted 2026-10-14. From then on, every change to the frozen specification needs approval through a full Core Maintainer vote. Eligibility is narrow: a change must address a critical security vulnerability or a release-blocking correctness or interoperability defect. Feature additions and discretionary redesign do not qualify, and changes that miss the criteria must not be submitted for a vote.